Claude Code is the example of an agentic coding solution that Anthropic's Enterprise AI Transformation Guide gives for engineering teams. According to the guide, solutions like Claude Code assist with code generation, reviews and debugging, and also with more robust tasks such as feature prototyping and code migrations. The guide says that engineering teams undergo fundamental changes in their software development lifecycles as these tools assist with that work.